# Decision Guide: What Should Survive Tool Result Clearing?

Tool result clearing (`clear_tool_uses_20250919`) is a context editing strategy on the Claude API, in beta under the header `context-management-2025-06-27`. It removes old tool results as a conversation grows. These questions help settle its configuration.

**Does one tool return information needed for the whole task?** Name it in `exclude_tools`, for example `"exclude_tools": ["web_search"]`. Listed tools never have their uses or results cleared. No tool is excluded until you supply a list.

**Is the record of what Claude called still useful?** If so, leave `clear_tool_inputs` at its default of `false`: results vanish, but the original calls remain. If the call parameters are no longer needed, enable the option and they are cleared along with the results.

**Does the application rely on prompt caching?** Clearing invalidates the cached prefix. Setting `clear_at_least`, such as `{"type": "input_tokens", "value": 5000}`, demands a minimum per activation, and the API leaves the strategy unapplied when it cannot clear that many tokens. The option is unset by default.

**Are some calls answered with `status: "running"`?** These need no protective setting. Such a call and its results are untouched by every tool result clearing option.

**Is the likely benefit unclear?** Test the configuration on the token counting endpoint. In Python, pass the beta and the `context_management` edits to `client.beta.messages.count_tokens(...)`. Then compare `context_management.original_input_tokens`, the unedited size, with `input_tokens`, the size after clearing. The difference is the saving.